Maintenance work orders are sometimes reopened, closed late or corrected after the fact. To catch these, Claude for Manufacturing (an Anthropic plugin) asks IT for each file to span the last 90 days of `opened_at` on a rolling basis, with changed records sent again in full within that span. Conflicts are settled on `work_order_id` in favour of the most recent file. These are the window and correction rules of the plugin's maintenance export spec.